A machine learning student assumes that adding examples to a prompt always improves generated SQL. A recorded Promptfoo evaluation in the Claude Cookbook guide "Text to SQL with Claude" (September 23, 2024) offers a counterexample. It compared four prompt styles on two older models. Few-shot means examples in the prompt, chain-of-thought (CoT) means explaining the reasoning before the SQL, and RAG means retrieving the relevant schema entries.

| Prompt | Claude 3 Haiku | Claude 3.5 Sonnet |
|---|---|---|
| Basic | 83.3% | 88.9% |
| Few-shot | 77.8% | 94.4% |
| CoT + few-shot | 88.9% | 100% |
| RAG + few-shot + CoT | 88.9% | 100% |

For Claude 3 Haiku, few-shot alone passed fewer tests than the basic prompt, while Claude 3.5 Sonnet improved with it. These pass rates are hardcoded from that one run, so the student needs to run `promptfoo eval` again to measure current models.